Beyond the project itself, the Compliance API's Delete project (Claude Enterprise only) can touch two kinds of chats when its target is in the new projects experience. The first kind comes from an upgraded classic project, the type that bundles chats. Such chats can continue in sessions in the cloud, the upgrade moves most of the owner's sessions to the new project, and the delete can remove some of them. The second kind is a chat that the owner opened from a Cowork session that the delete removes. It can stop taking messages and may not remain after the call.